**Q: Before I start tweaking settings, is there a way to see which of my Claude Code skills are eating the most context?**

Yes, run `/doctor` in Claude Code. It shows how much context the skill listing uses and which skills contribute the most to it. The skill listing is the list of your skills, with descriptions, that Claude sees on every turn.

Two settings let you act on what you find. `skillListingBudgetFraction` caps the whole listing at a share of the context window, `0.01` by default. `skillListingMaxDescChars` limits the description text shown for each skill, `1536` characters by default. Increasing either one preserves more description text and uses more context per turn, while lowering the per-skill limit fits more skills under the overall budget.